**Where a `search_result` block may appear: Messages API versus Managed Agents**

`search_result` is a content block type on Claude Platform that holds your own text, a `source` and a `title` so that Claude can cite it. The Messages API accepts the block in two positions: inside a tool result returned by one of your custom tools, or directly in the `content` of a user message, which is called top-level content. Managed Agents is stricter and accepts `search_result` blocks only in tool results. There, each block needs `citations.enabled` set to `true`, and `agent.message` events don't include citations.